**Q: AirOps AI Marketing Platform: main use cases?**

AirOps names four in its Claude Marketplace listing, under "What you can do." You can build an AI content program, which covers measuring brand presence and publishing content to fill gaps. You can earn trusted third-party placements on sites that AI engines trust. You can amplify influential voices and channels, meaning creator and social content. Finally, you can engage key communities such as forums, Reddit, and review sites. Each of the four is AirOps' own description of what the Claude-powered platform lets marketers do.